Thirty different monitors fired during Lena's week, and she wants the next person to see which ones mattered without scrolling through all thirty. The alerts table in the `oncall-handoff` report template, from Anthropic's claude-tag-oncall plugin, uses four columns:

```
| Alert | Count | Actionable? | Verdict |
|---|---|---|---|
| <monitor name> | <n> | yes / no / once | <what it meant, or a tuning proposal> <thread link> |
```

It lists the monitors that account for most of the fires, usually a handful, then one aggregate line: "`<k>` other monitors, `<n>` fires". "Actionable" means a human did something other than acknowledge, so an ack alone does not count. Every row links the Slack thread where that alert was handled, in the verdict column or as a dedicated link, plus the incident channel when one exists.